**Reading the workspace ID, diagnosing caching and budgeting tokens in Python**

To read the workspace ID from a response's headers, the Anthropic Python SDK offers client helpers that shipped on 2026-08-18 in version 0.123.0. For diagnosing cache behavior, version 0.102.0 (2026-05-13) introduced the cache diagnostics beta. The earliest of these additions, version 0.96.0 (2026-04-16), brought token budgets along with `user_profiles`.